**Why the web agent's settings don't transfer to a desktop agent**

Two agents serve a sheet-music publisher. One browses composer catalogs online, and a new one will operate desktop notation software. To save time, the developer plans to copy the full set of constructor arguments from the first to the second.

The copy needs trimming. In the Python and TypeScript SDKs, where both classes are in beta, the computer toolset class takes just three options: `configs` for which tools are enabled, `confirm` for approving or refusing each call, and `tool_configs` (TypeScript: `toolConfigs`) for fields on the `tools` entry. The browser toolset class takes those plus the URL policy, the file policy and the state report.

```typescript
const desktop = new MyDesktop(display, { confirm });
```

`MyDesktop` is the developer's driver class for the `display`. A driver that implements `type`, `key` or `hold_key` must have `confirm`, or the constructor raises a configuration error, unless `configs` turns those tools off.